During a demo rehearsal, Owen, a solutions engineer, taps the help button in a client's iPhone app and no chat window appears. He needs to know where to look first.

The fast decision tree in the Contact Center iOS runbook, from the partner-built Zoom plugin in anthropics/knowledge-work-plugins, has an entry for this symptom. A Zoom Contact Center UI that does not open points to an invalid `entryId` or `apiKey`, or to a missing init/listener sequence.

Owen has two checks to make. The first is the credential: `entryId` serves chat, video and ZVA entry points, while `apiKey` serves scheduled callback and campaign/tag use cases, so for chat he verifies the `entryId`. The second is the sequence: the SDK context should be initialized early, and the channel service obtained and listeners/delegates registered before actions such as starting the channel UI.